Workflow runs, which an agent in Claude Managed Agents (beta) can start once dynamic workflows are on, are suited to work with many pieces, such as hundreds of documents. Every agent inside a run uses tokens, so a run should be reserved for a task that needs one. A simple agent has no such tasks and should have the feature off. On the `multiagent_20261001` type the feature is on by default, so turning it off takes an explicit setting:

```
workflows: {"type": "disabled"}
```